Anthropic's Code Modernization Playbook illustrates platform modernization with a sample scenario about an unnamed retail chain. The chain used Claude Code to convert its self-hosted infrastructure to AWS Lambda functions, which transformed cron-based automation into real-time updates. According to the scenario, the change eliminated the 24-hour delay in inventory updates and enabled real-time stock checks across stores.